During an on-call shift, Marcus wants a quick look at which limits were customized for a workspace. He has a terminal, an API key and the workspace's ID, and he doesn't want to write a program for it.

A single curl call to the Claude API's List Workspace Rate Limits endpoint does the job:

```bash
curl https://api.anthropic.com/v1/organizations/workspaces/$WORKSPACE_ID/rate_limits \
    -H 'anthropic-version: 2026-10-21' \
    -H "Authorization: Bearer $ANTHROPIC_API_KEY"
```

He sets `WORKSPACE_ID` to the ID of the workspace and `ANTHROPIC_API_KEY` to his key, which is sent as a bearer token in the `Authorization` header. The `anthropic-version` header is optional for this endpoint, and the call above sets it to `2026-10-21`. With no query parameters, the response lists only the groups and limiter types that have a workspace-level override, with every matching entry in a single page.